**Q: My client sends a control request that takes a while. Is there any progress signal in the TypeScript Agent SDK?**

Yes, on Agent SDK v0.3.203 or later. Watch for `SDKControlRequestProgressMessage`, which reports progress on a long-running control request that your client sent. It arrives with `type: "system"`, a type it shares with other messages, so identify it by `subtype: "control_request_progress"`.

Two fields matter. `request_id` matches the progress message to the request you sent, and `status` is either `"started"` or `"api_retry"`.

```typescript
function handle(message: SDKMessage) {
  if (message.type === "system" && message.subtype === "control_request_progress") {
    console.log(message.request_id, message.status);
  }
}
```